Which credential does an Anthropic SDK send when a process has both an API key and an access token in its environment? It sends the API key, in Python, TypeScript, C#, Go, Java, PHP, Ruby and Rust alike. Admin API requests that set up customer-owned storage on Google Cloud Storage (Enterprise Frontier Safeguards, a Claude Platform beta) need the `org:admin` access token instead. Run your program with `ANTHROPIC_API_KEY` unset and with the token assigned to `ANTHROPIC_AUTH_TOKEN`.

```bash
unset ANTHROPIC_API_KEY
export ANTHROPIC_AUTH_TOKEN="<token>"
```